Darius, a freelance consultant automating admin tasks for an architecture practice, was writing a form where his client would pick how its central Claude Code settings operate. He needed the exact strings that identify each choice as a parameter.

The beta Claude API defines a parameter type for the Claude Code managed settings mode, `BetaClaudeCodeManagedSettingsModeParam`. It is one of two objects, each identified by its `type` value.

`BetaClaudeCodeManagedSettingsOrganizationModeParam` has `type: "organization"`:

```json
{ "type": "organization" }
```

`BetaClaudeCodeManagedSettingsRBACGroupsModeParam` has `type: "rbac_groups"`, where RBAC is short for role-based access control:

```json
{ "type": "rbac_groups" }
```

Darius mapped his form's two options to those two strings, keeping them lowercase and keeping the underscore in `rbac_groups`. The endpoint that changes an organization's mode is `POST /v1/organizations/claude_code/managed_settings/configuration`, in the beta organization section of the Claude API.